The chatbot for a bakery chain's holiday orders is down because its API key is inactive. The on-call developer tries to switch it back on through the Admin API using another API key, is refused, and wonders whether a general update request would slip past the restriction.

It won't. A Claude Console organization has two Admin API requests that enable a key:

```
POST https://api.anthropic.com/v1/organizations/api_keys/{api_key_id}/enable
```

```
POST https://api.anthropic.com/v1/organizations/api_keys/{api_key_id}
{"status": "active"}
```

Each one counts as a sensitive action, since enabling a key changes who has access. By default both must be sent with an access token that has the `org:admin` scope, and an API key gets a 403 with `api_key_sensitive_actions_disabled`. The developer picks either form, unsets `ANTHROPIC_API_KEY` so the SDK or `ant` CLI doesn't send the key, and retries with the token.